**Telling which connector calls reach Anthropic**

Whether a connector call from the Claude Science desktop app goes through Anthropic depends on the kind of connector. External services called by a local connector (Featured or custom) are contacted without Anthropic on the path. Calls that do travel through Anthropic's connector service, the same way as in claude.ai, are those made to connectors that Anthropic hosts, taken from the claude.ai connector directory.